GitHub operations and MCP connector traffic in Claude Code cloud sessions travel over separate channels. They don't use the session's network, whose outbound traffic is filtered to the cloud environment's allowlist of hosts. For that reason both can keep working in a session where requests to other hosts are being blocked for not appearing on the allowlist.